Volunteers join a community-theatre ticketing project in waves, so its maintainer plans a bot that invites newcomers to the Claude Console organization. He already holds a Console Admin API key and knows it can call the Admin API, which manages members and invites. Sending invitations looks covered.

There's an exception he has to plan for. Inviting members is one of the organization's sensitive actions, and by default only a token with the `org:admin` scope can perform those. Being able to call the Admin API doesn't give the key that ability.

The invitation step should therefore run with an `org:admin` token, a short-lived credential that acts as a person or a service account. It suits a person at a terminal or an automated job whose platform has an identity provider.